A team with an existing CLAUDE.md project context file can ask Claude Code for ideas on improving it. Claude looks over the file as it stands, explores the codebase, and proposes changes drawn from what it finds there. Anthropic's guide of November 25, 2025 says this is done with the same command that generates a starter file for a project without one: `/init`.